**Could someone show a complete config for shipping only Claude Code events, no metrics, to a SIEM? We want to audit Bash and MCP calls in detail.**

Put this `env` block in Claude Code's managed settings. It exports OpenTelemetry events only, with full tool detail turned on for MCP and Bash auditing:

```json
{
  "env": {
    "CLAUDE_CODE_ENABLE_TELEMETRY": "1",
    "OTEL_LOGS_EXPORTER": "otlp",
    "OTEL_LOG_TOOL_DETAILS": "1",
    "OTEL_EXPORTER_OTLP_LOGS_PROTOCOL": "http/protobuf",
    "OTEL_EXPORTER_OTLP_LOGS_ENDPOINT": "https://siem.example.com:4318/v1/logs",
    "OTEL_EXPORTER_OTLP_HEADERS": "Authorization=Bearer your-siem-token"
  }
}
```

Replace the endpoint and token with your own. `OTEL_LOG_TOOL_DETAILS` adds command strings, server and tool names, and tool input, which can carry sensitive session content, so the receiving collector must be approved to hold it. Sessions that export to the Enterprise Admin Console's collector don't use this setup; forward their events from that collector.